**No ID translation table needed for the Anthropic-managed offering**

Model strings carry over unchanged between the Claude API and Claude Models on Google Cloud (Anthropic managed). An app pinned to an older Sonnet keeps `claude-sonnet-4-6`, `claude-sonnet-5` or `claude-sonnet-5-5`. One on an older Opus keeps `claude-opus-4-6`, `claude-opus-4-7`, `claude-opus-4-8`, `claude-opus-5` or `claude-opus-5-5`, and older Fable code keeps `claude-fable-5` or `claude-fable-5-1`. Newer entries follow the same pattern: Claude Haiku 5.5 is `claude-haiku-5-5`, Claude Sonnet 5.6 is `claude-sonnet-5-6`, Claude Opus 5.6 is `claude-opus-5-6`, and Claude Fable 5.2 is `claude-fable-5-2`.